At a music academy, teachers should enter embedded lessons as hosts and pupils as ordinary attendees. The developer building this also has meeting numbers pasted in with spaces. He wants to know what goes inside the token that admits each person.

Pattern 3 of "Retrieve Meeting Details and Subscribe to Events", a guide in the partner-built Zoom plugin in anthropics/knowledge-work-plugins, builds the Zoom Meeting SDK signature payload like this:

```javascript
const payload = {
  sdkKey: process.env.ZOOM_SDK_KEY,
  mn: String(meetingNumber).replace(/\D/g, ''),
  role: parseInt(role, 10), // 0 = participant, 1 = host
  iat,
  exp,
  tokenExp: exp
};
```

`sdkKey` comes from the `ZOOM_SDK_KEY` environment variable. `mn` is the meeting number with every non-digit stripped, which handles his spaces. `role` is an integer, 0 for a participant and 1 for a host, so teachers get 1 and pupils get 0. `iat`, `exp` and `tokenExp` carry the timing values.